`threads-content-experiments`, a skill included in the Threads Insights - Automations.app plugin in the Claude marketplace, designs tests for Threads content. The test that it designs is bounded and organic. It can concern hooks, topics, formats or calls to action. Automations.app makes the plugin and names content testing among the areas that its skills cover.